Claude Mythos, which Anthropic describes as its most advanced cybersecurity model, reached AWS GovCloud (US) for the first time with Anthropic's announcement of November 30, 2026. The version offered there is Claude Mythos 5.2. Verified U.S. public sector security teams can use it for cyber defense through Amazon Bedrock, and no Mythos model had been available in AWS GovCloud (US) before.